When a Claude Managed Agents webhook endpoint gets some kinds of events but never others, its subscriptions are the thing to check. An endpoint is sent nothing for event types it has not subscribed to. One subscribed only to `session.status_idled`, for instance, will not see `vault_credential.refresh_failed`. The Event types setting of the endpoint controls this, with subscriptions chosen per `data.type` value.